AI Fluency for Scientists (beta) on Claude Academy devotes one part, titled "Give AI the context and goals it needs", to the problem of generic answers. It teaches that AIs tend to answer generically unless they have context about a person's work. Learners see what an AI needs to know in order to be helpful and how to make that context persist between sessions.